Checking a prompt's size before sending it to Claude on Amazon Bedrock (bedrock-runtime) goes through an API that belongs to Amazon Bedrock itself. A developer working there with one of the four supported models (Claude Haiku 4.5, Claude Sonnet 4.6, Claude Opus 4.5 or Claude Opus 4.6) obtains the token count from the API named `CountTokens`. That is how Claude's token counting feature is delivered on bedrock-runtime.